Jedify is a plugin listed in the Claude marketplace at claude.com/marketplace/plugins/jedify, where an "Add to Claude" link is offered. Its listing summarizes the product in one line: "Governed, live business context for you and your agents - so they reason and act on your organization’s trusted data, definitions, and knowledge." The agents in that line are the user's AI agents, so the context is meant to serve both people and the agents working for them.